**Questions and answers: how the deal-sourcing skill writes to founders**

*What is the skill?*
`deal-sourcing` is a private equity (PE) workflow in the private-equity vertical plugin of Anthropic's GitHub repository anthropics/financial-services. It discovers target companies, checks the firm's CRM for existing relationships, and drafts personalized outreach emails. Its stated uses are sourcing new deals, prospecting companies in a sector and reaching out to founders.

*Will the drafts sound like the sender?*
That is the aim of the skill's voice matching rule. Where the user has sent earlier outreach emails, Claude is told to study them for tone and style. To locate examples, it searches Gmail "sent" emails for keywords like "reaching out", "introduction" and "partnership".

*What goes in the email?*
Four things go in. The first is a brief intro covering who the sender is and the firm; if the firm intro isn't known, Claude asks the user for it. The second is why the company drew attention, with a specific reference to its product, market position or growth. The third is what the firm wants, described as a partnership and not just a transaction. The last is a soft ask, for which the skill offers "Would you be open to a brief conversation?"

*How long and how formal is it?*
The maximum is 4-6 sentences, because founders are busy. The tone is professional but warm and not overly formal, since, according to the skill, founders respond better to genuine, concise outreach.

*Can a standard template be reused?*
No. The skill says never to use generic templates. Each email should refer to the company's specific product, recent news or market position.